**What should a video-posting agent built on Claude be checking along the way?**

*So I'm sketching an agent that makes short videos and puts them on social media. There are lots of moving parts, and I'm not sure where things need a second look.*

Complex workflows like this are where environment inspection, meaning Claude observing the results of its actions, becomes especially valuable. An agent that creates videos and posts them to social media might need to:

- Generate the video content using various tools
- Verify the output quality and timing
- Check that the audio and visual elements align correctly
- Confirm that posting to the social platforms succeeded

Only the first item produces content. The other three are inspection steps that tell Claude whether the work came out as intended.